Recruiters have started complaining about their hiring assistant, which runs on `claude-haiku-5-5`. Asked to reschedule an interview, it sometimes reaches for the function that edits a job posting. The trouble appeared after the function list grew from 25 to 70.

The growth crossed a known threshold: Claude's ability to pick the right tool degrades once more than 30–50 tools are available. Claude Platform's tool search tool counters this by loading a small, relevant set on demand, so selection accuracy stays high even across thousands of tools.

To apply it, the developer adds this entry to the `tools` array:

```json
{"type": "tool_search_tool_bm25_20251119", "name": "tool_search_tool_bm25"}
```

All 70 definitions stay in the request. The 3–5 most frequently used remain non-deferred, and the rest get `defer_loading: true`, so they appear only when a search finds them. The feature is stable and covers Claude 4.5 and later models.